**`from anthropic import AnthropicVertex` and a multi-region client**

`AnthropicVertex`, imported from the `anthropic` Python package, builds a client for Claude Models on Google Cloud (Google managed). Given a project ID and a region of `"us"` or `"eu"`, it targets a multi-region endpoint, which sends requests to any region in the United States or the European Union respectively.

```python
from anthropic import AnthropicVertex

project_id = "MY_PROJECT_ID"
region = "eu"  # Multi-region identifier: "us" or "eu"

client = AnthropicVertex(project_id=project_id, region=region)
```